**`onSessionJoin()` in the Zoom Video SDK for Windows**

`onSessionJoin()` is the delegate callback where the event-driven pattern from the Zoom plugin's `video-sdk/windows` skill handles the local user. It does two things in order. First it gets the video helper with `sdk->getVideoHelper()` and calls `startVideo()` to start the user's own video. Then it looks up the local user through `sdk->getSessionInfo()->getMyself()` and subscribes to self video. `SubscribeToUser` is the skill's own helper that attaches a user's video canvas to a window.

```cpp
void onSessionJoin() override {
    IZoomVideoSDKVideoHelper* videoHelper = sdk->getVideoHelper();
    videoHelper->startVideo();

    IZoomVideoSDKUser* myself = sdk->getSessionInfo()->getMyself();
    SubscribeToUser(myself);
}
```